By the time an application gets the response to a turn in which Claude called `web_search` and no client tool, the search has normally run and the model has already been given its output. That ordering fails only when the process stops short of completion, most often through a pause. The mechanism behind this on the Claude API is the server-side loop, which works this way for turns that call only server tools.